**I'm new to this and "modular agent design" sounds abstract. What would the actual pieces be?**

Anthropic's guide "Building effective AI agents" gives concrete ones. It describes a composition pattern, meaning agents are put together from reusable tool modules and centrally defined prompts. A system built this way might have separate modules for web search, database queries and email composition. Alongside those, it might keep prompt templates for different reasoning styles, such as analytical, creative and technical, or for different roles. According to the guide, following this pattern lets you quickly define the agents you need during development and select predefined resources as needed.